Mira leads a small product team that built a trial agent on Claude Managed Agents, and the experiment has ended. She has been keeping a spreadsheet of "agents we no longer use" and wants to retire this one through the API instead.

The call that fits is the Archive Agent endpoint of the Claude API, which is documented among the beta endpoints. It archives one Managed Agents agent, and its method and path are `POST /v1/agents/{agent_id}/archive`. Mira replaces `{agent_id}` with the unique identifier of the trial agent and sends the Managed Agents beta header, as the documented example does:

```bash
curl https://api.anthropic.com/v1/agents/$AGENT_ID/archive \
    -X POST \
    -H 'Content-Length: 0' \
    -H 'anthropic-version: 2026-10-21' \
    -H 'anthropic-beta: managed-agents-2026-04-01' \
    -H "Authorization: Bearer $ANTHROPIC_API_KEY"
```

The endpoint answers with the agent object.